**Q: Zoom Windows Meeting SDK chat: how do I bold or cross out part of a message?**

Call a style method on `IChatMsgInfoBuilder`, the builder that assembles a chat message, and pass the range of text to style. The Windows chat example in the partner-built Zoom plugin (in Anthropic's knowledge-work-plugins repository) lists four basic text styles, each taking only a start and an end position:

- `SetBold(start, end)` makes the range bold.
- `SetItalic(start, end)` makes it italic.
- `SetUnderline(start, end)` underlines it.
- `SetStrikethrough(start, end)` crosses it out.

The positions are 0-indexed character positions. One message can carry different styles on different ranges: the plugin's formatted-message sample sets the content first, applies `SetBold` to one word and `SetItalic` to another, and then calls `Build()`.